A biotech program manager is drafting the risk section of an early-stage research plan. The scientists have given him only one worry, that the assay may be noisy, and he suspects the list should be longer.

The Adversity Response Planning skill in Anthropic's Bio-Research plugin offers six reasons why adversity in research is inevitable:

- Technology doesn't work as advertised.
- Biological assumptions prove false.
- The researcher gets scooped.
- A key collaborator leaves.
- Funding runs out.
- Results don't support the hypothesis.

The skill gives this list to back its claim that almost every project suffers an existential crisis or sharp turn. It spans tools, biology, competitors, people, money and data. The manager can read each reason aloud to the team and ask whether it could happen to their program.